Can a script take an organization from no Slack connection to fully configured channels? Not entirely. Linking a Slack workspace happens in claude.ai, as do some other tasks, and an organization needs at least one Slack workspace or Enterprise Grid set up first. Once Claude Tag (Claude answering mentions in Slack) has that connection, automation can work on channel and workspace settings through the Claude Tag API, which is in beta and restricted to Claude Enterprise organizations.